An `invalid_request_error` keeps appearing in the logs of a patent research tool, always at the step that measures a request ahead of sending, and never at the step that sends it. The failing requests enable web fetch and tool search, and some reach a prior-art database through the MCP connector.

Those inputs explain the error. Claude's token counting endpoint, `messages/count_tokens`, rejects a few things that the Messages API accepts. They include every server tool except the advisor tool (web search, web fetch, code execution and tool search are examples) and the MCP connector.

For these requests, the tool should skip the advance count and send them to the Messages API. The response's `usage` object reports the tokens used, so the figure arrives after the call. Requests that carry only client tools or the advisor tool can still be counted in advance.